**Making Claude Code honor the machine's PowerShell execution policy**

To have Claude Code's PowerShell tool calls, hooks, and status line commands obey the execution policy in effect on the machine, you must stop it from adding `-ExecutionPolicy Bypass`. Claude Code adds that argument by default so that `.ps1` scripts and module imports work on default-Restricted Windows installs. The switch that turns it off is the environment variable `CLAUDE_CODE_POWERSHELL_RESPECT_EXECUTION_POLICY` with the value `1`, shown here in the `env` block of a `settings.json` file:

```json
{
  "env": {
    "CLAUDE_CODE_POWERSHELL_RESPECT_EXECUTION_POLICY": "1"
  }
}
```